An office facilities bot orders desk repairs, and its developer makes the slow vendor lookup answer "still checking" and report later. The company's Claude Platform organization has HIPAA readiness enabled, and these Messages API requests return a 400 error containing `not available for HIPAA-configured organizations`.

Async tools aren't available to such an organization. A request uses them if it has the wait tool, a running result (`status: "running"`) or a late result (a further result for the same call).

Convert the async calls into ordinary calls. End each running call, replace its first result in `messages` with one final result, and remove its late results and any emptied `user` message. Add a `user` message if `messages` now end with Claude's response. Remove the wait tool from `tools`, plus any `tool_addition` or `tool_removal` block for it. This invalidates the prompt cache from the start and can fail the thinking-block prefix check.